A member-owned Plugin in a Claude Enterprise organization can be shared with one person, with an RBAC Group, or with everyone, and the Claude Plugins API uses a distinct object shape for each. One person is identified by `user_id` (the member's User ID) under the type `organization_member`. A group is identified by `rbac_group_id` under the type `rbac_group`. Everyone is expressed by the type `organization` alone. In results from `GET /v1/organizations/plugins/{plugin_id}/shares`, this object is the `target` of each PluginShare.